The AngelList plugin is listed in the Claude marketplace at claude.com/marketplace/plugins/angellist. It is built on AngelList MCP (MCP stands for Model Context Protocol) and is aimed at fund managers. The listing carries the tagline "Turn your fund into something you can talk to." and includes an "Add to Claude" link. AngelList describes the product as putting a manager's entire fund at the other end of a prompt.